The result `#<Output numbers=[#<FamousNumber value=3.14159... reason="Pi is...">...]>` shows what a Ruby program receives from Claude's structured outputs, the feature that makes a response conform to a JSON schema. The outer object belongs to `Output`, the `Anthropic::BaseModel` subclass sent as `output_config: { format: Output }`. Each list element belongs to the nested model `FamousNumber`, which has `value` and `reason` fields. In the Claude Ruby SDK, this typed object is read from the message returned by `client.messages.create`:

```ruby
message.parsed_output
```